Removing a Claude Code spend limit, either one set for a single member or the default for a workspace, produces an entry in Anthropic's Compliance API activity feed (`GET /v1/compliance/activities`). The entry may carry `spend_limit_id`, `workspace_id` and `account_id`, though all three are optional and nullable strings. Such removals are filed under the activity type `workspace_member_spend_limit_deleted`.